**Briefing: how Mid-Ohio Food Collective is taking FreshTrak to more food banks**

**Subject.** FreshTrak is the software platform that Mid-Ohio Food Collective builds for pantries, soup kitchens, shelters and food banks. The figures here come from Anthropic's case study of the Food Collective's use of Claude.

**Reach.** On an average day, FreshTrak serves 35,000 families nationwide, and it handles more than 12.5 million household visits in a year. When the case study was written, 22 food banks were already on the platform and several more were onboarding. The case study adds that the visits are more than a count: anyone who comes by way of a physician's referral is enrolled in the food Farmacy, the Food Collective's program for referred patients, before walking in.

**Constraint.** Each state brings its own eligibility logic, reporting formats and consent language, and adapting FreshTrak to a state used to take months of hand work.

**Change.** That state-specific adaptation now takes days. As a result, onboarding and training time has fallen by half since the team began building with Claude.

**Example.** Houston's food bank serves roughly 1,600 partner agencies across 18 counties. The Food Collective mapped that food bank's entire neighbor-services model against FreshTrak in a single working session and came away with a 90-day build plan.

**Leadership view.** Nick Davis, the Food Collective's Chief Innovation Officer, described the gain as one of pace. "Hunger is an income and root cause problem, and software is how we get at the problem one household at a time," he said. "Claude did not change what we believe. It changed how fast we can act on it."